A phone photo of a marked-up print, a portal export with fields in an unfamiliar order, a spreadsheet of line items without drawings, a forwarded email thread that buries the requirement several messages down, and a PDF drawing package sent with "can you do this?" are all ways a request for quote can reach a plant. Because no standard format exists, the claude-for-manufacturing plugin reduces all of them to one consistent structure before quoting. That structure is the intake form, emitted by the `customer-inquiry-intake` skill.